**We run a bank and a small online shop arm, and someone mentioned 10Clouds. What do they actually do with Claude?**

10Clouds Financial Institutions is listed as a Select-tier service partner on the Claude Marketplace. The firm calls itself an enterprise AI company that helps financial institutions and e-commerce organizations put Claude-powered solutions into production. By its own account, it does this through its proprietary AIConsole platform and a team of 100+ AI, banking and technology experts. The company says those resources let enterprises launch AI agents, AI workflows and agentic commerce solutions at scale.